To see from Terraform which permissions one RBAC Role holds in an Anthropic organization, a configuration needs that role's ID and the Anthropic Terraform provider. The provider is beta pre-release software, and a configuration declares it with the following source address:

```hcl
source = "anthropics/anthropic"
```

The role's ID is passed as the required string argument `rbac_role_id`, and the data source that accepts it and returns the permission list is `anthropic_rbac_role_permissions`.